**The API returned a click, but nothing happened on my desktop. Why?** *New to this. Here's what Claude sent:*

```json
{
  "type": "tool_use",
  "id": "toolu_01HqCF3nJ4Vzr8sTkPZ2wxYA",
  "name": "left_click",
  "toolset_name": "computer",
  "input": { "coordinate": [640, 60] }
}
```

That block describes an action; it doesn't perform one. Requests from Claude's computer use tool (`computer_toolset_20260801`) are abstract, in the manner of "move mouse" or "take screenshot". The missing piece is what's called tool implementations: integration code that converts each request into an actual operation in the virtual environment.

For this block, your code dispatches on `name` together with `toolset_name`, clicks at `[640, 60]` on your container or virtual machine, and returns a `tool_result`. Anthropic's reference implementation has working examples in `computer_use_demo/tools`, inside `computer-use-demo` in the `anthropics/claude-quickstarts` repository.